Anthropic.Mcp is the package in the Anthropic C# SDK that provides helpers for MCP, an open standard. Within the anthropics/anthropic-sdk-csharp workspace it is neither the core SDK, which is the Anthropic package, nor one of the five providers for Bedrock, Foundry, Vertex AI, AWS and Google Cloud. Like the other packages, Anthropic.Mcp maintains its own changelog with release notes and version history.